**We pushed `disableRemoteControl` to every employee machine, yet people working over SSH from the Claude desktop app can still connect to Remote Control. Did the rollout fail?**

The rollout may well have worked, because this is expected behavior. In a Desktop SSH session, Claude Code doesn't run on the employee's computer. It runs on the remote machine, and the settings it reads are that machine's settings. A `disableRemoteControl` value that exists only on the employee's computer never reaches that process, so the session can still connect to Remote Control.

When you plan coverage for this setting, count the SSH hosts as places where Claude Code runs and reads its settings, not just the laptops and desktops people sit at.